The `ref` claim, added under `claims` in a Workload Identity Federation (WIF) rule's `match` block, pins GitHub Actions authentication to a protected branch. With `"ref": "refs/heads/main"`, or the release branch in its place, pull-request runs and feature branches do not match the rule that grants Claude API access.

```json
"match": {
  "subject_prefix": "repo:your-org/your-repo:*",
  "claims": {
    "ref": "refs/heads/main"
  }
}
```